Stable status applies to async tools, the Messages API feature for answering a slow Claude tool call now and sending its result later, on these platforms:

- Claude API
- Amazon Bedrock
- Amazon Bedrock (bedrock-runtime), through InvokeModel only, not Converse, and not in AWS GovCloud
- Claude Platform on AWS
- Claude Models on Google Cloud (Anthropic managed)
- Claude Models on Google Cloud (Google managed)
- Microsoft Foundry

The supported models vary by platform.